**Q: I've seen Claude's clickable cause-and-effect diagrams used for nonprofit logic models. I'm a product manager, so I figure that's not for me?**

It applies to your work as well. Asking Claude "where are the weak links" works on any chain of cause and effect, and nonprofit programs are only one case. A product strategy qualifies, as does a policy argument or anything else where the steps sound right but haven't been pushed on. That phrase is what gets you clickable arrows, each showing the assumption a step depends on, in place of a static diagram of boxes. Describe your strategy in chat, ask Claude to draw the chain of reasoning behind it, and include the weak-links question.